**Which Python libraries the helper scripts need**

A systems administrator is preparing a machine where colleagues will use Anthropic's slide tooling, and he needs to know which Python libraries it relies on. The pptx skill in the anthropics/skills GitHub repository lists four pip packages as dependencies: `python-pptx`, `Pillow`, `defusedxml` and `lxml`.

The skill ties this group of packages to four of its scripts:

- `scripts/slide_text.py` outputs each slide's content as markdown.
- `scripts/thumbnail.py` makes a labeled grid of every slide.
- `scripts/clean.py` deletes slides, media and rels that are no longer referenced.
- `scripts/office/validate.py` runs schema, relationship, content-type, chart and slide checks.

A content check such as `python scripts/slide_text.py output.pptx` therefore draws on this set. The skill lists its other dependencies separately: `pptxgenjs` from npm, LibreOffice and `pdftoppm`.